At a game studio, the database administrator uses one PostgreSQL role for schema changes and a second role, `agents_app`, for the running service. The developer of the studio's playtest-summary agent expects to write grant statements by hand after every schema update.

Self-hosted Claude Managed Agents can do the granting. With `store.backend: postgres`, when the role that runs the server's `migrate` command differs from the role that the servers use, `store.migrate_grant_to` names the servers' role. Every migration then grants that role the privileges that it needs. The setting has no default.

```yaml
store:
  migrate_grant_to: agents_app
```

Its environment variable is `CMA_STORE__MIGRATE_GRANT_TO`. A Kubernetes deployment sets the Helm chart's `migrate.grantTo` value instead.